**Q: If I want to change an answer I gave during ai-governance-legal setup, do I have to repeat the entire interview?**

No. The plugin, from the anthropics/claude-for-legal repository, keeps its configuration in a plain text file you can edit directly: `~/.claude/plugins/config/claude-for-legal/ai-governance-legal/CLAUDE.md`. Three commands also help:

```
/ai-governance-legal:cold-start-interview --redo
/ai-governance-legal:cold-start-interview --check-integrations
/cold-start-interview --redo <section>
```

The first runs a full re-interview, the second re-checks what is connected, and the third re-interviews one part. According to the cold-start-interview skill, the sections most often adjusted after first setup are the use case registry and red lines, vendor AI review red lines, and the regulatory regimes in scope.